# Decision Guide: Picking a Current Model to Follow Claude Opus 4.5

Claude Opus 5.6 is the recommended replacement for Claude Opus 4.5, but a team can weigh the whole current lineup. Four properties separate the candidates on the Claude API.

| Model | Input / output per million tokens | Reliable knowledge cutoff | Thinking | Default effort |
| :-- | :-- | :-- | :-- | :-- |
| Claude Fable 5.2 | $8 / $40 | Jun 2026 | Adaptive (always on) | `high` |
| Claude Opus 5.6 | $4 / $20 | Oct 2026 | Adaptive (always on) | `medium` |
| Claude Sonnet 5.6 | $2 / $10 | Oct 2026 | Adaptive (always on) | `medium` |
| Claude Haiku 5.5 | From $0.10 / $0.50 | Jun 2026 | Adaptive | `medium` |

**If recent knowledge matters most,** look at Claude Opus 5.6 or Claude Sonnet 5.6. The reliable knowledge cutoff marks how far a model's knowledge is most extensive and reliable. Claude Opus 4.5, a model with text and image input and text output, reaches May 2025 on that measure, with training data through August 2025. All four current models are more than a year later.

**If base price decides,** Claude Haiku 5.5 starts lowest and Claude Fable 5.2 is highest.

**If the application sets a thinking budget by hand,** expect a different mechanism. Claude Opus 4.5 uses extended thinking, the manual `budget_tokens` mode. The current models use adaptive thinking, where the model decides how much to think and effort steers it. Claude Haiku 5.5 is the only one of the four for which adaptive thinking is not designated always on.

**If requests leave effort unset,** check the default. Claude Opus 4.5 supports the effort parameter and defaults to `high`. Among current models, only Claude Fable 5.2 shares that default.